**Checklist: asking questions correctly during `/claude-api build-eval`**

The `claude-api` skill's `/claude-api build-eval` command interviews a developer in order to build an eval, a set of inputs with a way to run and grade a Claude app on them. This checklist describes how the agent conducting that interview is meant to ask.

**When `AskUserQuestion` is available**

`AskUserQuestion` is the tool that presents multiple-choice questions.

- Related questions are batched, with at most four in one call.
- Every question has two, three or four concrete options.
- No "Other" option is added by the agent. The tool appends a free-text one by itself.

**When it is not available**

- Headless runs may lack the tool. The fallback is a single short question at a time.

**At the two sign-offs**

- The eval's inputs need the user's explicit approval, and so does the grading method. Both are always required.
- The proposal is stated, approval is requested, and work stops until a clear yes arrives. Neither silence nor the agent's own judgment that the proposal is fine counts as that yes.
- These two pauses are the only ones that wait for an answer in prose rather than a click.

**After several rounds of refinement**

- The final version of the inputs or the grading method is restated in one message and confirmed once more before anything is built on it. After five refinements, both sides can easily lose track of what was actually agreed.